The `anthropic_beta` array is where Amazon Bedrock's InvokeModel API looks for the names of Claude betas. It sits in the request body, and InvokeModel does not read betas from a header. This matters to users of the Anthropic SDK and the `ant` CLI, since both call InvokeModel on the `bedrock-runtime` endpoint. In the Anthropic Python SDK, names passed to `client.beta.messages.create` as, for example, `betas=["compact-2026-09-04"]` are placed in the body by the SDK.